**We're adding approve, deny and block buttons for connector requests to an internal admin tool. What key goes behind them, and how will the clicks be attributed?**

Use an Enterprise Admin API key that holds the write scope for connector requests. A Compliance Access Key can't approve or deny requests, and it can't set or remove blocks. The Activity Feed records each such write in the key's organization, with the key itself appearing as an `api_actor`. A write that changes nothing records no activity, so the number of feed entries won't always match the number of calls your tool made. These operations belong to the Admin API's Connectors API, which is in beta for Claude Enterprise organizations and unavailable to organizations with HIPAA readiness enabled.